The `retention_age` key under `risk_detection` says how long self-hosted Claude Managed Agents keeps the reviews and past checks of risk detection, which flags risky sessions. It has no default value, and without one nothing is deleted.

```yaml
risk_detection:
  retention_age: 672h
```

Deletion begins about a minute after you apply such a change, can't be undone, and continues if you turn risk detection off. Below `672h`, the server won't start when you set `serve: true` yourself. With `serve` unset and risk detection offered, it uses `672h` instead and still deletes data.